**My teammate wants to measure lost reasoning by counting affected requests. I'd rather see it by conversation. Does any tool give both levels of detail, and is it safe with my key?**

`shared/preserved-thinking-migration/drop_block_probe.py`, from the Claude API skill's preserved-thinking migration workflow, replays a captured conversation with the controls turned on. It records what the API dropped and why, for each turn and for the conversation as a whole. Your instinct is sound: on models with preserved thinking, such as Claude Opus 5.5, one edit to an earlier turn invalidates every later thinking block, and the same stale block fails on each replay, so request counts overstate the damage. The probe is Python 3 without dependencies. Only its live modes require credentials, and it never prints them.